The social studies lesson plan produced under Anthropic's `k12-lesson-plan-creation` skill is organized into seven sections, listed in teaching order:

1. At a glance
2. Compelling & supporting questions
3. Lesson goals & background for the teacher
4. Source set (2 sources)
5. Lesson sequence
6. Exit ticket
7. If you adapt this lesson